**Q: Okay, I clicked "Add to memory" and the import finished. Is there a quick way to check what Claude actually picked up?**

Yes. Once a Claude memory import is complete, your updated memory appears shortly after. Click the "See what Claude learned about you" button, and Claude starts a new conversation using this prompt:

```
I updated my memory. What did you learn about me?
```

You can also review the individual entries in the memory panel of the new memory experience. Checking is useful because memory imports, which bring in context from another AI provider, are experimental, and Claude may not always incorporate imported memories successfully.